Trend 3 of Anthropic's 2026 Agentic Coding Trends Report, "Long-running agents build complete systems," traces how long agents can work. Early agents did one-shot tasks lasting a few minutes at most, such as fixing a bug, writing a function or generating a test. By late 2025, AI agents were producing full feature sets over several hours. For 2026, the report predicts agents working for days at a time and building entire applications and systems, with minimal human intervention focused on strategic oversight at key decision points.